**On Kubernetes with split database roles: should `store.migrate_grant_to` go under `server.config` in my Helm values for self-hosted Claude Managed Agents?**

No. On Kubernetes, set the server chart's `migrate.grantTo` value instead. On other installs, the setting is `store.migrate_grant_to` (`CMA_STORE__MIGRATE_GRANT_TO`), which has no default and applies only with `store.backend: postgres`.

It exists for deployments in which one database role runs the server's `migrate` command and a different role runs the servers. The value is the servers' role, not the migrating one. With it set, each migration grants that role the privileges it needs. A settings file outside Kubernetes, with a servers' role named `agents_app`, would contain:

```yaml
store:
  migrate_grant_to: agents_app
```